An embedded iframe is how one party in a cobrowse session interacts with the other, while that other party has the SDK integrated into their website. In the Zoom Cobrowse SDK, the iframe side is called the agent and carries the value `role_type=2`. The website side is called the customer and carries `role_type=1`. The Zoom plugin's cobrowse get-started guide lists these as the two roles in a session.